**Operator service account and user profile in Linked billing**

The operator service account is the developer's own identity for sending billed requests in Linked billing, a beta Claude API feature that charges requests to a customer's Claude organization. Once the customer has approved the app, the developer's back end sends Claude API requests as this service account. Each such request names the customer's user profile, a record in the developer's organization that represents the customer, and Anthropic uses the profile's ID to determine whom to bill.